**Which models cost $5 in and $25 out**

A rate of $5 USD per million input tokens, $25 USD per million output tokens and $0.50 USD per million tokens for prompt cache reads applies to two models: Claude Opus 5 and Claude Opus 4.8. A team estimating a move from either one to Claude Fable 5.2, priced at $8 USD for input and $40 USD for output per million tokens, starts from an identical baseline. Cache read prices vary by model, so the $0.50 figure shouldn't be assumed for others.